Twenty-four tools appear by name in the Claude marketplace listing of a plugin for working with MyGeotab fleet data in Claude. Seven of those names are `AskDataAgent`, `GetSkill`, `ListEntities`, `GetEntity`, `GetCountOf`, `Get` and `Add`, while others refer to subjects such as reports, faults and media. This set of 24 belongs to the MyGeotab MCP plugin.